**Choosing who receives a chat message in a Zoom webinar**

A webinar attendee with a question for the panelists and someone greeting the whole audience use different calls in the Zoom Meeting SDK. Messaging everyone depends on that being allowed in the webinar. The partner-built Zoom plugin in anthropics/knowledge-work-plugins, in its Meeting SDK webinars reference, assigns the attendee's message to all panelists to `chatClient.send(...)` and the message to everyone to `chatClient.sendToAll`, with `chatClient` coming from `client.getChatClient()`.

```javascript
await chatClient.send('Question about pricing', /* to all panelists */);

await chatClient.sendToAll('Hello everyone!');
```